Warning and Info are two of the three severity levels in audit-xls, the spreadsheet-auditing skill in the earnings-reviewer agent plugin of Anthropic's anthropics/financial-services repository; the third is Critical, for wrong output. Warning marks something risky, with hardcodes, inconsistent formulas and edge-case failures as the skill's examples. Info marks a matter of style or best practice, such as color coding, layout or naming.